A curriculum coordinator has seen AI-made worksheets that were too easy and answer keys she couldn't trust. Before recommending a tool, she wants to know whether its maker compared results.

MagicSchool, an AI copilot for educators and students, ran A/B testing, a method that compares alternatives against each other. According to Anthropic's case study, MagicSchool found in those tests that Claude consistently produced more challenging and creative worksheets, along with more reliable answer keys. Both findings match the coordinator's two complaints.

Founder Adeel Khan summarized the company's view: "Claude stood out for its accuracy, speed, and ability to understand complex educational concepts." The coordinator keeps in mind whose evidence this is. The results come from MagicSchool's own testing, and the summary is its founder's assessment.